**Cloud platforms, the check and its controls**

Amazon Bedrock, Claude Platform on AWS, Google Cloud and Microsoft Foundry all run the preserved-thinking check, which requires replayed Claude thinking blocks to match the history that produced them. The controls for it, such as the `drop_block`/`error` field, are a separate question. Platforms that offer the betas use the same names, but each beta's page lists its own platforms. For an unlisted platform, read that platform's documentation before assuming the controls exist there.